`read_console` and `read_network` are optional member tools of the browser use tool (`browser_toolset_20260801`) in the Claude API. `read_console` reports a tab's console entries, where each line is a log, warning, or error. `read_network` reports the tab's network requests, where each line gives the method, URL, status, MIME type, and timing. Both return plain text with one line per entry, and both cover only what has accumulated since the previous read of that tab. The two members are disabled by default and are turned on through the toolset's `configs` field.